A student building a hobby project on the Claude API described a function to Claude that reads his reading list from a file. He sent a question, Claude asked for the function, and then nothing happened. He expected Claude to open the file itself.

The missing piece is on his side. A tool in the Claude API is a function the developer defines and exposes to Claude, and Claude does not execute it. The developer's code does. Tool use follows three steps:

1. Claude requests a tool call.
2. Your code executes the function.
3. The result goes back to Claude, and it keeps going.

His program stopped after step one. To finish the exchange, it has to notice Claude's request, run the file-reading function with the input Claude asked for, and send the output back in the next request. Claude then continues and can answer from the actual list.